A new investment committee member opens a shaded workbook and sees blue numbers on pale green cells, black numbers on white and a few green numbers. She asks how text color and background are meant to be read together.

The datapack-builder skill in Anthropic's Investment Banking plugin uses a two-layer color scheme, with mandatory font colors and optional fill colors. It sums the scheme up this way: "Font color tells you WHAT it is. Fill color tells you WHERE it is (if used)."

When fills are used, the layers combine as follows:

- An input cell has blue text on light green fill, meaning "User-entered data."
- A formula cell has black text on a white background, meaning "Calculated value."
- A sheet link has green text on a white background, meaning "Reference from another tab."